**Q: What's in `BetaManagedAgentsMemoryToolConfig`?**

It is the configuration for one specific memory tool in the Managed Agents API on Amazon Bedrock, with every default filled in. The object has four fields:

- `name` is the memory tool identifier, such as `memory_read` or `memory_append`.
- `type` holds the same value as `name`.
- `enabled` is a boolean.
- `permission_policy` is the permission policy for tool execution.

None of the four is marked optional. That sets it apart from the similarly named `BetaManagedAgentsMemoryToolConfigParams`, the override object, in which `type`, `enabled` and `permission_policy` are optional. Both `name` and `type` have the type `BetaManagedAgentsMemoryToolName`.